Before a Monday meeting, Tomas, a support lead at a furniture retailer, has a stack of customer cases to condense and an update to write for his manager. He would like an assistant that works from the company's actual Salesforce records instead of from notes that he pastes in.

Both jobs appear in the Claude marketplace listing for the Salesforce MCP Server, the server behind the Salesforce Headless 360 plugin, which is marked Beta. The listing says that knowledge workers can ask about pipeline, summarize cases, create campaigns, draft updates, and reason across accounts, opportunities and more. It describes this work as "grounded in real Salesforce data." For Tomas, that means asking in the chat for a summary of the cases and then for a draft of the update. By the same description, a colleague in marketing could create a campaign.